**`time.sleep(60)` in a batch polling loop**

`time.sleep(60)` sets a one-minute pause between status checks in a typical Python polling loop for Claude's Message Batches API. The loop imports `time`, builds an `anthropic.Anthropic()` client, and calls `client.messages.batches.retrieve` again and again with the batch's ID. It breaks out when `processing_status` equals `"ended"`, and sleeps in every other case.

```python
import time
import anthropic

client = anthropic.Anthropic()

MESSAGE_BATCH_ID = "msgbatch_01HkcTjaV5uDC8jWR4ZsDV8d"

message_batch = None
while True:
    message_batch = client.messages.batches.retrieve(MESSAGE_BATCH_ID)
    if message_batch.processing_status == "ended":
        break

    print(f"Batch {MESSAGE_BATCH_ID} is still processing...")
    time.sleep(60)
print(message_batch)
```